Building security in from the beginning becomes more important when attackers benefit from agents just as defenders do. Anthropic expects teams that apply agentic tools to security from the outset to be in a stronger position against adversaries equipped with the same dual-use technology. This reasoning appears in Trend 8 of the 2026 Agentic Coding Trends Report, under the prediction "Threat actors scale attacks" and in its conclusion that "The balance favors prepared organizations."